Farmers renting tractors chat with a Go assistant that checks availability through functions the SDK runs automatically while Claude's reply streams. The engineer has the request prepared but can't work out where it goes, or where the iteration setting sits relative to it.

The configuration type for the Claude API Go SDK's streaming tool runner, a beta feature that builds each message and runs its tool calls, is `anthropic.BetaToolRunnerParams`. Its `BetaMessageNewParams` field holds the request params. `MaxIterations` is a separate field set beside it in the same struct.

```go
runner := client.Beta.Messages.NewToolRunnerStreaming(
    tools,
    anthropic.BetaToolRunnerParams{BetaMessageNewParams: params, MaxIterations: 5},
)
```

In this call, `params` is a `BetaMessageNewParams` value, and the field that receives it has the same name as that type. The struct is the second argument of `NewToolRunnerStreaming`, following `tools`, the `[]anthropic.BetaTool` with the availability functions.